When an end customer closes their account with a platform, the platform may want to remove the user profile it registered for that customer on the Claude platform. The User Profiles API provides a DELETE call for this, addressed to the profile's ID. Its name is Delete User Profile:

```
DELETE /v1/user_profiles/{user_profile_id}
```